**The `Skipped sources` line in `/status`**

`Skipped sources` is a line that Claude Code 2.1.243 added to the `/status` output on August 25, 2026. It named the managed settings sources that existed but were not being applied, with `managed-settings.json` as one example. A source appeared there because another managed source with higher precedence was active.